**Q: I've automated plenty of documents in .NET, and my understanding is that the presentation skill in the DevExpress Office & PDF File API plugin targets an API that works without Microsoft Office. Can you confirm?**

Confirmed. The skill, devexpress-office-file-api-presentation, is for building .NET applications with the DevExpress Presentation API. The plugin's Claude marketplace listing states that this API handles PowerPoint presentations programmatically without Microsoft Office. Four operations are named: creating, reading, modifying and exporting presentations. That means the skill's description covers work on existing PowerPoint files in addition to building new ones from code.